**Timeline of a session: video calls in order in the Zoom Video SDK for Web**

This sequence arranges calls from the video-rendering guide in the Zoom plugin for Claude, a partner-built plugin in Anthropic's knowledge-work-plugins repository.

**At initialization.** HD is enabled here. The guide says 720P and 1080P need WebRTC mode, switched on by including `webrtc: true` among the options given to `client.init()`.

**After joining.** The app obtains `stream` from `client.getMediaStream()` and can ask what the device handles:

```javascript
const maxVideos = stream.getMaxRenderableVideos();
if (stream.isSupportMultipleVideos()) {
  // Can render multiple participant videos
}
```

The first call returns how many videos the device can render. If the second reports no support, fewer simultaneous videos are possible, and the guide proposes considering active speaker mode.

**Once your camera is on.** `await stream.mirrorVideo(true)` gives a mirrored selfie view of your own video, and `stream.isVideoMirrored()` reads back the current state.

**Catching up with the room.** Participants who already had video on trigger no `peer-video-state-change` events for an app that joins mid-session, so their videos must be rendered manually. The guide's React `VideoGrid` component starts its participant list from `client.getAllUser().filter(p => p.bVideoOn)`.

**During the session.** Remote video depends on listening to `peer-video-state-change`, which the guide calls required. `VideoGrid` subscribes through `client.on`. A `'Start'` action adds the user returned by `client.getUser(payload.userId)` unless that user is already in the list, and any other action removes the user.

**On cleanup.** `VideoGrid` unsubscribes with `client.off('peer-video-state-change', handleVideoChange)`, passing the same handler that it registered.